**Q: If I look at the `claude_meetings` row in our usage report, am I seeing everything Claude Meetings consumed?**

No, that row covers only part of it. In the `product` field of `GET /v1/organizations/analytics/usage_report`, `claude_meetings` is work that Claude Meetings runs for the organization rather than for a user account. Some of that organization-level work is reported under `claude_code` instead, including work from before the organization's reports began to show `claude_meetings`. Other Claude Meetings usage, such as Claude using a member's connectors in a meeting, is reported as that member's own usage and not under `claude_meetings`. You see the value by passing `group_by[]=product`. The endpoint is a legacy report for organizations on a Claude Enterprise plan and needs an API key with the `read:analytics` scope.